A freelance consultant has taken on a client who advertises on Google, LinkedIn and Microsoft. The client wants a review of all three accounts together, and next month a report on LinkedIn alone. The consultant wonders which part of her Claude plugin is meant for such work.

In the Ads by Markifact plugin, that part is the component named `ads`. It runs paid ads across platforms through Markifact. Among other uses, it is meant for reports and audits that cover one or several ad platforms, such as Google Ads, Meta Ads, TikTok Ads, LinkedIn Ads and Microsoft Ads. Both of her jobs fit that description: the three-platform review is an audit covering several platforms, and the LinkedIn report covers just one.